**Found an outdated plugin in our Claude Enterprise org and want to delete it by script. Is there a compliance scope I can add for that?**

Deleting a plugin calls for a different key type. Write operations in the Admin API's Plugins API need an Enterprise Admin API key with the `write:plugins` scope. That covers creating, changing and deleting plugins, changing a plugin's installation settings, and changing a plugin marketplace's settings. A Compliance Access Key with `read:compliance_org_data` is for the read endpoints, such as listing plugins, versions, shares and marketplaces, while the Compliance API is on. You can keep using it to find the outdated plugin, then switch to the Enterprise Admin API key for the deletion itself.